Splitting a big cleanup across three subsidiaries' keys did not speed it up for a fashion group. The developer expected each key to bring its own allowance for removing old campaign projects and their attachments.

Anthropic's Compliance API has a delete budget keyed to the parent organization, and it applies on top of the shared request limit, which is also counted across every key under the parent. It covers two calls:

```text
DELETE /v1/compliance/apps/projects/{project_id}
DELETE /v1/compliance/apps/chats/files/{claude_file_id}
```

The first counts when the project is in the new projects experience, and the second counts when the file belongs to such a project. The cleanup should pace all of these deletes as one stream. A 429 from this budget has a `retry-after` of `1`, a minimum wait, so repeated refusals call for exponential backoff.